**Opus 4.6 advisor fails after moving to Sonnet 5**

*We changed the request model from `claude-sonnet-4-6` to `claude-sonnet-5` and kept `claude-opus-4-6` as the advisor. I assumed any Opus can advise any Sonnet, but now we get a 400.*

That assumption doesn't hold for the Claude API advisor tool (beta). When the executor (the request's top-level `model`) is `claude-sonnet-5` or `claude-haiku-5-5`, neither `claude-opus-4-6` nor `claude-sonnet-4-6` is a valid advisor. Set the `model` field inside the tool definition to one of these instead:

- Mythos: `claude-mythos-5-2`, `claude-mythos-5-1`, `claude-mythos-5`
- Fable: `claude-fable-5-2`, `claude-fable-5-1`, `claude-fable-5`
- Opus: `claude-opus-5-6`, `claude-opus-5-5`, `claude-opus-5`, `claude-opus-4-8`, `claude-opus-4-7`
- Sonnet: `claude-sonnet-5-6`, `claude-sonnet-5-5`, `claude-sonnet-5`
- Haiku: `claude-haiku-5-5`

The oldest Opus that these two executors accept is `claude-opus-4-7`.